Logs from a tabletop campaign generator show a strange hole. Claude starts calling a custom tool that stores an adventure module of about 20K tokens, and then the stream carries nothing for minutes. The developer suspects a flaky network and begins writing reconnect logic.

The gap matches the Claude API's default behavior. Unless a tool sets `eager_input_streaming`, the API holds each tool-input parameter until it has been completely generated and validated. Only afterwards does it emit `input_json_delta` events, the stream events that carry pieces of the tool's JSON input. A 20K-token parameter means a multi-minute stretch with no data.

Setting `"eager_input_streaming": true` on the storage tool makes fragments flow while Claude writes. The API then stops validating that parameter, so the generator needs its own way of coping with invalid JSON before it turns the flag on.